One student's history vanished from a maths tutoring app. The app deletes older turns as soon as a response carries a summary marker, and this time the marker held nothing.

The app uses compaction at a token threshold, the `compact_20260112` edit, on the Claude Messages API. Normally the messages that come before a `compaction` block can be dropped. Two checks come first.

Look at the block's `content`. If no summary was generated, it is `null`, the API ignores the block, and nothing has been compacted, so the original messages must stay.

Then look at async tools, such as the app's slow worksheet generator, which is answered with `status: "running"` and completed later. If such a call was still running at the block, the earlier messages must stay as well.